**How to add a batching reminder to a Claude Fable 5.1 tool loop in Python**

These steps make Claude Fable 5.1 request independent tools together in an agent loop. They rely on a turn-scoped system message, a beta feature of the Claude API. Such a message is an entry in the `messages` array with `role: "system"` and `clear_at: "next_user_message"`. As soon as a later user message exists, the API clears the earlier copies, and the model reads only the most recent one.

1. Define the reminder text.

```python
BATCH_NUDGE = (
    "First privately list what you need next; then request every item "
    "that doesn't depend on another's result in this one response."
)
```

2. Enable the beta. Turn-scoped system messages need the `mid-conversation-system-clear-at-2026-08-21` beta header. With the Python SDK, call the beta client and pass the header name in `betas`. Here `tools` is your list of tool definitions and `messages` is the conversation so far.

```python
import anthropic

client = anthropic.Anthropic()

response = client.beta.messages.create(
    model="claude-fable-5-1",
    max_tokens=16000,
    betas=["mid-conversation-system-clear-at-2026-08-21"],
    tools=tools,
    messages=messages,
)
```

3. Run the requested tools and collect their `tool_result` blocks in a list named `tool_results`. Append that list as the user message, then put the reminder directly after it.

```python
messages.append({"role": "user", "content": tool_results})
messages.append(
    {"role": "system", "content": BATCH_NUDGE, "clear_at": "next_user_message"}
)
```

4. Repeat step 3 every time tool results go back. Each round gets its own new system entry, positioned behind the user message that holds the results, so the reminder always sits at the end of the current request.